The `/cold-start-interview` skill in Anthropic's claude-for-legal litigation-legal plugin asks solo practitioners how they run conflicts clearance. It notes that a solo's version of this process is usually informal, consisting of memory plus a check of the client list. The skill says that this is fine and tells Claude to capture whatever the process is, so the practice profile reflects how the lawyer actually clears conflicts.